A contractor is brought in to add meeting-note summaries to a team's internal wiki. He signs in with his Azure account, calls Claude in Microsoft Foundry, and receives `403 Forbidden`, while the same code works for a permanent staff member.

A `403 Forbidden` from Claude in Microsoft Foundry can mean that the Azure account lacks the necessary permissions. Those permissions come from Azure role-based access control (RBAC). The fix is to have an appropriate RBAC role assigned for the Foundry resource, for example **Foundry User** or **Cognitive Services User**.

The contractor asks for one of those roles on the team's Foundry resource and then retries the request. This error differs from `401 Unauthorized`, for which the checks are whether the API key is correct or the Microsoft Entra ID token has expired.